# Which Budget Actions Can Be Undone?

Some choices about a Claude Managed Agents session budget are adjustable, and two are final. A budget is a hard spend cap on one session, list-priced and in USD, with its amount written in cents. The table applies to raw HTTP under the `managed-agents-2026-04-01` beta header, where each action is a POST.

| Action | Request | Adjustable later? |
|---|---|---|
| Create with a cap | `POST /v1/sessions` including `budget` | Yes, by an update |
| Create without a cap | `POST /v1/sessions` with no `budget` | No |
| Raise or lower the cap | `POST /v1/sessions/$SESSION_ID` with a new `budget` | Yes, above consumed list cost |
| Remove the cap | `POST /v1/sessions/$SESSION_ID` with `{"budget": null}` | No |

**Final choice one: starting uncapped.** Budgets are create-only. A session that began without the field has no route to a cap afterwards.

**Final choice two: removal.** Sending null is one-way, and that session can never be budgeted again.

**The adjustable case has a floor.** A cap can go higher or lower, but the new `max_list_cost` must exceed the list cost consumed so far. Take a session raised from `"2500"` to `"4000"` cents. While it has spent $18.00, it can return to `"2500"`. After it has spent $31.00, `"2500"` is no longer permitted, though `"3500"` is.

**A pause is recoverable.** Work that hits the cap pauses at `budget_reached`, and an accepted update resumes it. This body sets a $40.00 cap:

```json
{ "budget": { "type": "limit", "max_list_cost": { "amount": "4000", "currency": "USD" } } }
```